**What's a sensible order for troubleshooting "AWS authentication failed" in Claude Code?**

Read the hint first. If it says credentials are managed by this environment, the launching app owns them, so retry or contact your administrator. Otherwise:

1. Refresh your AWS credentials in case they expired. Run the command named in the message when `awsAuthRefresh`, the setting for your refresh command, is set. If it isn't, refresh your SSO sign-in, access keys, API key, or proxy token yourself.
2. If credentials are current, confirm the required IAM permissions are attached to the identity you're using and that the selected model is enabled for your account and region.
3. See which identity your requests use:

```bash
aws sts get-caller-identity
```